A member of a gateway-connected organization may send a message in Claude for Microsoft 365, get the connection form instead of a reply, and be unable to connect until Office provides a fresh token. The message stays unsent, though leaving the add-in open usually restores its text after connecting. Opening the add-in can trigger the same form. This happens with ID tokens: they expire after about an hour, Office can hand back the expired one, and the add-in waits as long as 30 minutes for a replacement. An access token is therefore the preferred choice for Microsoft sign-in.